**Briefing: the jurisdiction admission in a DMCA counter-notice**

The takedown skill in Anthropic's ip-legal plugin (claude-for-legal repository) treats consent to federal jurisdiction as a central risk of a §512(g)(3) counter-notice, the document a subscriber sends after a host has removed content under a §512 notice.

**What the gate warns.** Before delivery, the skill shows a boxed warning titled "BEFORE THIS COUNTER-NOTICE GOES ANYWHERE". It states that a counter-notice is made under penalty of perjury and also consents to federal court jurisdiction. The signer is described as consenting to be sued in federal court in the claimant's judicial district, or as designating a district if outside the US. In the gate's words, "This is a jurisdiction admission you make by signing."

**What the drafting list requires.** The skill's list of §512(g)(3) elements describes the district differently. There, the subscriber consents to the jurisdiction of the federal district court for the district where the subscriber's own address is located. A subscriber outside the US consents to any district in which the service provider may be found. The same element requires accepting service of process from the person who provided the notification or from that person's agent. The two descriptions point to different districts, the claimant's in the gate and the subscriber's in the element list.

**Who approves.** The gate names an approver drawn from the practice profile, the plugin's configuration for the user's practice, at Enforcement posture → Approval matrix. According to the skill, counter-notices generally go to someone above the approver for an ordinary DMCA takedown, and the federal-jurisdiction admission is the stated reason.